**Calls: how a script touches the outside world**

Calls are the only means by which a script reaches files, the network, and credentials in a Claude Managed Agents session with async tools (beta). The agent has to make its tool calls from within a script. If it calls one of its tools outside a script, the call doesn't run, no event is produced for it, and the agent gets an error.